**Reply to a developer: middleware for Java and C# services outside the Claude API**

You asked whether your Java and C# services can use Anthropic SDK middleware, given that one reaches Claude through Microsoft Foundry and the other through Amazon Bedrock.

Platform support is not an obstacle. Middleware is stable on Microsoft Foundry, on Amazon Bedrock and on Amazon Bedrock (bedrock-runtime). It has the same stable status on the Claude API, on Claude Platform on AWS, and on Claude Models on Google Cloud in both the Anthropic managed and the Google managed offerings.

In Java, you register middleware when creating the client with `.addInterceptor(first).addInterceptor(second)`. Inside each one, `nextClient.execute(request, requestOptions)` forwards the request to the next handler. In C#, the client takes `Handlers = [first, second]`, and the forwarding call is `next(request, cancellationToken)`.

That forwarding call determines what your code can do. Whatever precedes it executes while the request is outbound, so request inspection or replacement goes there. Whatever follows it executes once the response is coming back, so response inspection or replacement goes there. Finish by returning the response from the call or a replacement for it.

You also mentioned a latency dashboard. Keep in mind that middleware runs on each attempt to send a request, and the SDK's automatic retries count as attempts. One API call from your service that is retried will produce several timing samples, although your code receives just one result, after the final attempt.